Paying $2,400 on the first day of a subscription covers ten people for twelve months at $20 per seat per month. Anthropic gives this figure, with a January 1 start date, to show how an annual Claude Team plan with 10 Standard seats is charged. It reflects pricing for US customers before tax, and Anthropic may change prices and plans at its discretion.